# Session threads in Managed Agents on Amazon Bedrock

In the Claude API's beta Managed Agents interface on Amazon Bedrock, a *thread* is an execution thread within a `session`. The two are not one-to-one. Every session has exactly one primary thread, and it can also have zero or more child threads. A session with no child threads therefore has a single thread, while a session with three child threads has four in total.

To read one of those threads, use the Get Session Thread (Amazon Bedrock) endpoint:

```
GET /anthropic/v1/sessions/{session_id}/threads/{thread_id}
```

The path mirrors the containment: the session comes first, and the thread is addressed beneath it. Both placeholders are path parameters of type string.

| Parameter | Meaning |
|---|---|
| `session_id` | Unique identifier of the session the thread belongs to |
| `thread_id` | Unique identifier of the thread to retrieve |

Because a session can hold several threads, the session ID alone does not say which thread you want, and the path names both. One call retrieves one thread, so an application that holds the IDs of two threads in the same session makes two requests that differ only in `thread_id`.

The endpoint returns a `BetaManagedAgentsBedrockSessionThread` object. The name spells out its scope: it belongs to the beta, to Managed Agents and to Amazon Bedrock, and it represents a single session thread rather than the whole session.